**Handling internal Claude usage at a platform company**

Staff at a company that offers Claude to outside customers may also use Claude themselves. That internal usage requires no per-customer identifier, and the company shouldn't set one up for its employees. The opaque ID that Anthropic issues, known as a user profile, exists to represent an end customer, and an employee of the platform isn't one.